An organization that has been showing its board rows of numbers in a static spreadsheet may want something that people can read at a glance. Dashboards, trend analyses, charts, infographics and impact visualizations serve that need, and all of them can be generated from the same raw program statistics. The tool for the job is Claude, which finds patterns in the uploaded data and then uses its file creation tools to build visuals ready for presentation. This workflow appears in Claude Academy under the title "Visualize program data."